**Which part handles sign-in, Web Fetch and marketplace sync?**

When an administrator traces a sign-in request, the connection test, or a Web Fetch made in the Claude tab, the traffic comes from the Claude Desktop window. The same is true of connections to remote managed MCP servers and of syncing configured plugin marketplaces. In Claude Desktop on 3P this part is called the app, as distinct from the Claude Code engine that runs sessions and the sandboxed shell where task commands execute.